Google Cloud credentials are the authentication method for Claude Models on Google Cloud (Anthropic managed). Users of that offering do not need Workload Identity Federation (WIF), the setup in which a Google Cloud workload exchanges a Google-signed identity token for a short-lived Claude API access token. They can skip registering the Google issuer with Anthropic and binding a Google service account to an Anthropic service account.